To show teammates your work on some code through a shared Claude Code cloud session on an Enterprise or Team plan, run the session against a repository that is hosted on github.com and that wasn't uploaded. If the existing session doesn't meet that description because its code came from an upload, begin a fresh one. Sharing is refused for cloud sessions that use uploaded code on these plans, since permission to view that code can't be verified.